**Exercise and solution: completing a session setup for Claude Managed Agents in Go**

*Task.* A nightly Go job uses the Anthropic Go SDK and its beta Managed Agents API. The variables `client`, `ctx`, `agent` and `environment` already exist. Extend the job so that the local file `orders.csv` is available to a new session at `/orders.csv`, and so that the session starts with async tools enabled.

*Hints.* Two calls are needed. The upload must come first, because the session refers to the file by the ID that the upload returns.

*Solution.*

```go
ordersFile, err := os.Open("orders.csv")
if err != nil {
    panic(err)
}
defer ordersFile.Close()

file, err := client.Beta.Files.Upload(ctx, anthropic.BetaFileUploadParams{File: ordersFile})
if err != nil {
    panic(err)
}

session, err := client.Beta.Sessions.New(ctx, anthropic.BetaSessionNewParams{
    Agent:         anthropic.BetaSessionNewParamsAgentUnion{OfString: anthropic.String(agent.ID)},
    EnvironmentID: environment.ID,
    AsyncTools: anthropic.BetaManagedAgentsSessionAsyncToolsParamsUnion{
        OfEnabled: &anthropic.BetaManagedAgentsSessionAsyncToolsEnabledParams{},
    },
    Resources: []anthropic.BetaSessionNewParamsResourceUnion{{
        OfFile: &anthropic.BetaManagedAgentsFileResourceParams{
            FileID:    file.ID,
            MountPath: anthropic.String("/orders.csv"),
        },
    }},
})
if err != nil {
    panic(err)
}
fmt.Println(session.ID)
```

*Commentary.* `client.Beta.Files.Upload` receives the opened file in its `File` field, and `file.ID` names the upload from then on. Mounting happens in `Resources`: each file entry is an `OfFile` value that pairs `FileID` with `MountPath`, the latter wrapped in `anthropic.String`. For async tools, the `AsyncTools` union gets a pointer to an empty `BetaManagedAgentsSessionAsyncToolsEnabledParams` in `OfEnabled`.

A solution that creates the agent on every nightly run should be corrected. Agents persist, and the session only needs the stored ID.